**`tool.call` and `fs.write` audit hooks in a Claude Code policy mod**

`tool.call` and `fs.write` hooks let a Claude Code policy mod, an organization's code-running plugin listed in `prependPlugins`, keep an audit trail in the debug log. In JavaScript:

```javascript
on('tool.call', async ($, e, next) => {
  $.ui.log('audit tool.call ' + e.tool, { to: 'debug' })
  return next(e)
})
on('fs.write', async ($, e, next) => {
  $.ui.log('audit fs.write by ' + next.origin.plugin + ' ' + JSON.stringify(e.path), { to: 'debug' })
  return next(e)
})
```

Running first, it records what was requested before any user's mod changes it. The mod name leads and the path is quoted, so a path a mod picks can't pass for another field.